**Zoom Phone Dashboard scopes**

The Zoom Phone Dashboard table in the granular OAuth scopes reference of the partner-built Zoom plugin (anthropics/knowledge-work-plugins) contains only read scopes. Each endpoint's scope begins with `phone:read:` and is listed once with `:admin` and once with `:master`. The endpoint "Get call QoS" is a typical entry, with these two scopes:

```
phone:read:call_qos:admin
phone:read:call_qos:master
```